Safety classifiers on Claude Platform inspect a response during streaming, and they can stop it when they find a possible policy violation. The stream then ends as a refusal. Because the check runs while text is being delivered, the stop sometimes comes after the app has displayed part of the answer. The code that handles the stream therefore has two jobs: it detects that the stream ended in a refusal, and it discards the partial text.